# Code review: credentials in a Claude apps gateway config

A pull request proposes this fragment of `gateway.yaml` for a shared Claude apps gateway. Its description says the database is still a container started with `docker run --rm -p 127.0.0.1:5432:5432 -e POSTGRES_HOST_AUTH_METHOD=trust postgres`, and that a job will overwrite the token file periodically.

```yaml
store:
  postgres_url: postgres://gateway:hunter2@db.example.com/gateway
upstreams:
  - provider: anthropic
    auth:
      oauth_token: ${file:/var/run/secrets/anthropic-oauth-token}
```

**The container.** That command gives you a throwaway Postgres for local development. It should not back a shared deployment.

**The password in the URL.** Please move it to `store.password`, which accepts any characters and wins over credentials in the URL. If the user differs from the one in the URL, `store.username` overrides it. The URL is itself a secret, so reference it through a variable.

**The bearer token.** Choosing `oauth_token` is reasonable, since our org issues short-lived tokens instead of long-lived API keys. It sends `Authorization: Bearer`, whereas `api_key` would send `x-api-key`. The refresh plan won't work, though. The gateway reads this bearer once at startup, so a new token means remounting the secret and restarting.

The restart rule covers any key, token or key file in an upstream's `auth` block. The one exception is `identity_token_file`, the Workload Identity Federation field, where a new token takes effect without a restart.

Requested change to `store`:

```yaml
store:
  postgres_url: ${POSTGRES_URL}
  username: gateway
  password: ${file:/var/run/secrets/postgres-password}
```